The tres-report-analyzer skill, which belongs to the TRES Finance plugin for Claude Code, keeps its detailed analysis checklist for each TRES report type in the file `references/analysis-playbook.md`. The skill's main instructions tell Claude to read that file during the analysis step, and they give only the general pattern of what to examine for reconciliation, balance, transaction, cost basis and ERP reports.